**Q: We're on Claude Platform on AWS. How does creating a telemetry destination differ from the plain API-key call?**

Both the host and the authentication change. You post to the regional AWS endpoint and have curl sign the request with SigV4 using your AWS credentials. The request also carries a session token header and an `anthropic-workspace-id` header:

```bash
curl https://aws-external-anthropic.$AWS_REGION.api.aws/v1/organizations/telemetry_destinations \
    -H 'Content-Type: application/json' \
    -H 'anthropic-version: 2026-10-21' \
    --aws-sigv4 "aws:amz:$AWS_REGION:aws-external-anthropic" \
    --user "$AWS_ACCESS_KEY_ID:$AWS_SECRET_ACCESS_KEY" \
    -H "x-amz-security-token: $AWS_SESSION_TOKEN" \
    -H "anthropic-workspace-id: $ANTHROPIC_AWS_WORKSPACE_ID" \
    -d '{
          "endpoint_url": "https://gateway.example.com",
          "workspaces": {
            "type": "all"
          }
        }'
```

This beta call registers an OpenTelemetry destination covering all of the organization's workspaces.